**One script instead of a copy per environment**

Lucía maintains two nearly identical token scripts for Claude Desktop on 3P, one for the staging testers and one for everybody else. They differ by a single word, and she keeps fixing bugs in both.

She can install one credential helper, the executable that prints the app's inference token, and vary its arguments through configuration. A helper receives no arguments unless `inferenceCredentialHelperArgs` is set. That key takes a JSON array of strings, and Claude Desktop passes each entry as one argument, in order and exactly as written:

```json
{
  "inferenceCredentialHelper": "/opt/corp/bin/corp-cred-helper",
  "inferenceCredentialHelperArgs": ["--environment", "production"]
}
```

This configuration runs `/opt/corp/bin/corp-cred-helper --environment production`. The testers' configuration passes another value to the same script, and the approach works for tenants too. Secrets must stay out of the arguments.